Alts-brief, a skill in Anthropic's Claude for Financial Advisors plugin, covers the case where one of its attention flags can't be evaluated because an input is missing, such as no IPS (investment policy statement) target, no cash balance or no as-of date. Claude is to name the flag and say what's missing instead of removing it from the list. The skill notes that a flag that silently disappears reads as "nothing to worry about here," which differs from "this couldn't be checked."